A logistics company lets Claude query its shipment-tracking servers through an MCP tunnel in Claude Enterprise. Corporate policy sends all outbound traffic through a web gateway, and the network team's standard template cuts connections after a fixed duration or a fixed number of bytes. The developer needs to know whether that template can be reused.

It can't be used unchanged. The setup component and the tunnel client of the tunnel stack can reach Anthropic through an HTTP forward proxy, which is separate from the stack's own proxy, `mcp-proxy`. Every forward proxy in that role must set no time limit and no size limit on the connection. The rule holds whether or not the forward proxy intercepts TLS. The developer asks the network team to apply the required forward proxy settings, with both limits removed for this connection.